# Background work in a Claude Code session: subagents and background sessions

Claude Code has two kinds of work that continue while you do something else. A subagent handles a side task for the current session. A background session is a whole session that keeps running on its own, as happens when `/background` detaches it and frees your terminal.

**Forked subagents.** `/subtask <task>` spawns a forked subagent, which is a background subagent that inherits the full conversation. It works on the task while you keep working, and its result comes back to the same conversation when it finishes. `/fork` serves a different purpose, because it copies the conversation into a separate background session. One exception applies: when agent view is turned off, `/subtask` isn't available and `/fork` spawns the forked subagent instead.

**Tracking the work.** `/tasks`, also available as `/bashes`, lets you view and manage the current session's background work. The list includes subagents that have already finished.

**Identifying the session.** `/status` opens the Settings interface on the Status tab, with version, model, account and connectivity, and it works while Claude is responding. Its `Session kind` row has three possible values:

| Value | Meaning |
|---|---|
| `background job · attached` | A background session with a terminal attached |
| `background job · unattended` | A background session with no terminal attached |
| `interactive` | Any other session |

**Stopping or leaving.** `/stop` stops the background session you're attached to, or the one you send it to as a peek reply. The transcript and any worktree are kept. If the session should keep running without you, detach with `/exit` or press `←` instead.